**I asked Claude "What is quantum computing?" through the Anthropic API and got a good answer. Then I sent "Write another sentence" and it wrote about something unrelated. Is this a bug?**

It is expected behavior. Your second request contained only "Write another sentence", and requests to the Anthropic API are independent of one another. Claude had no memory of the quantum computing discussion and no idea what you were referring to, so it produced a sentence about something completely random.

The fix is to put the earlier exchange into the second request. Send three messages together: your original question as a user message, Claude's answer as an assistant message, and "Write another sentence" as a new user message. With that history in the request, Claude knows which topic to continue.